# Email to our organization admin: your part in the ZDR workspace split

**Subject: Two Claude workspaces needed**

We are separating requests from end customers who qualify for zero data retention (ZDR) from those who don't. On the Claude API, Claude Platform on AWS, and Claude Models on Google Cloud (Anthropic managed), this is done with workspaces in four steps: create them, turn on 30-day retention for the ineligible group, point workloads at them, and, on the Claude API, test each one. The first two steps need an organization admin.

**Creating them.** Please make one workspace per group and leave the Default Workspace out of both roles. On the Claude API it is open to every user whose organization role allows API access. Nothing carries over from our existing workspaces, so review spend and rate limits on each new one, plus data residency settings if we use US-only inference.

**One question first.** Were our ZDR terms signed outside the Verification Portal? If so, we must ask the Anthropic account team before any traffic goes through a new workspace.

**Turning on retention.** Enable 30-day retention only for the ineligible customers' workspace. If the company has a Business Associate Agreement (BAA) that covers protected health information (PHI) only under ZDR, PHI can't go through that workspace. PHI on a model that requires 30-day retention means asking the account team about a separate HIPAA-ready organization and sending none until they confirm that it's ready.

**Checking the result.** Before eligible traffic moves, open platform.claude.com/data-controls/retention in the Claude Console and pick each workspace from the top dropdown menu if there is one. The ineligible workspace should show standard (30-day) retention and the eligible one should not; if it does, tell the account team. Please look carefully, because a wrong setting returns no error.